**The 1-hour cache TTL on a Claude subscription**

A Claude subscription gets the 1-hour prompt cache TTL from Claude Code without `ENABLE_PROMPT_CACHING_1H`, as long as usage stays within the plan's included amount. The longer TTL covers your own turns and some of the helper requests Claude Code makes beside them. Once the account starts drawing on usage credits, Claude Code drops those turns to the 5-minute TTL. Setting `promptCacheTtl` to `1h` keeps the 1-hour cache on the main conversation while usage credits are being spent.